**Q: Our team uses Claude in Slack a lot, and I'm curious how many tokens go to scheduled runs compared with direct messages. Can the Enterprise usage report separate those?**

It can. Claude in Slack is called Claude Tag, and the legacy Claude Enterprise endpoint `GET /v1/organizations/analytics/usage_report` sorts its usage into spend categories. The `claude_tag_categories[]` filter accepts five of them: `dm`, `engaged`, `monitoring`, `proactive` and `scheduled`. Usage with no category never matches this filter.

To compare categories, add `group_by[]=claude_tag_category`, which breaks out per-category values:

```
GET /v1/organizations/analytics/usage_report?starting_at=2026-03-01T00:00:00Z&claude_tag_categories[]=scheduled&claude_tag_categories[]=dm&group_by[]=claude_tag_category
```

Here `scheduled` means that a scheduled routine ran, and `dm` means direct messages with Claude.